A translation agency's project managers get a phone notification whenever the agency's file-conversion agent wants to run a command, and they tap yes or no. The backend developer has to pass that tap back to the waiting session.

In Claude Managed Agents, the answer travels as a `user.tool_confirmation` event. Its `result` is `"allow"` or `"deny"`, and a denial may include a `deny_message` for the agent:

```json
{ "type": "user.tool_confirmation", "tool_use_id": "sevt_abc123", "result": "allow" }
{ "type": "user.tool_confirmation", "tool_use_id": "sevt_def456", "result": "deny", "deny_message": "Read .env.example instead" }
```

Despite its name, `tool_use_id` takes the event ID of the `agent.tool_use`, `agent.mcp_tool_use` or `agent.custom_tool_use` event that triggered the pause. That ID starts with `sevt_`; a `toolu_` ID is the wrong value. The backend should store the `sevt_...` ID with each notification. If a manager clears several requests at once, those confirmations can share one `events` request.